**Finding the text in raw streaming events**

When a Claude Messages API response is streamed as server-sent events, the reply "Hello!" can come in two fragments, both addressed to the content block at `index` 0:

```sse
event: content_block_delta
data: {"type": "content_block_delta", "index": 0, "delta": {"type": "text_delta", "text": "Hello"}}

event: content_block_delta
data: {"type": "content_block_delta", "index": 0, "delta": {"type": "text_delta", "text": "!"}}
```

To collect the words, read the `text` field from every `content_block_delta` event whose delta has the type `text_delta`.